**Async hooks and session lifetime**

An async hook in Claude Code, a command hook that runs in the background with `"async": true`, has its results delivered only while the session runs. When a `claude -p` session ends, Claude Code kills any async hook that is still running. If the hook's work must outlive that session, have the hook start a fully detached process.